When Claude calls a quick tool and a minutes-long test run at the same time through the Messages API, the quick tool's output is ready first, yet under ordinary tool calling Claude doesn't see it. Every result is held up until the test run returns. To avoid that delay, the application can report the slow call as still running and deliver its outcome in a later message. The feature that allows this is async tools, which works on select models, for example Claude Sonnet 5.5.